`HKLM\SOFTWARE\Policies\Claude` is the registry key where Claude Desktop on Windows reads its policy, as string (`REG_SZ`) values looked up by name. Intune, Group Policy, or any tool that writes machine policy can deliver them. For Claude for Government, a `.reg` file looks like this, with the agency's host in place of the placeholder:

```text
Windows Registry Editor Version 5.00

[HKEY_LOCAL_MACHINE\SOFTWARE\Policies\Claude]
"bootstrapUrl"="https://<claude-for-government-host>/gateway-api/user/bootstrap"
"disableDeploymentModeChooser"="true"
"deploymentMode"="3p"
```